**My understanding is that the privacy-legal triage looks at federal sectoral law before it gets into individual regimes' assessment triggers. Have I got the order right?**

You have. Step 3 of the use-case-triage skill, the mandatory assessment check in the privacy-legal plugin from Anthropic's claude-for-legal repository, tells Claude to ask the activity-based federal overlay question before researching regime-specific triggers. A federal overlay is a sectoral federal regime, such as GLBA or HIPAA, that applies because of the kind of data being processed. The skill reasons that when processing touches a federally regulated data category, the overlay, not state privacy law, is usually the controlling framework, so it should surface early. If any overlay applies, Claude is to research and cite the specific provision before continuing.